Database migrations are risky, so the author of a schema-migration assistant on `claude-sonnet-5-6` wants a stronger model's plan before any SQL is written. Her first attempt forces the call through the request's `tool_choice` setting, and the model rejects it.

She is using the Claude API advisor tool (beta), where the executor, the request's `model`, consults an advisor model for planning. Eight executors reject forced `tool_choice`: `claude-fable-5-2`, `claude-mythos-5-2`, `claude-fable-5-1`, `claude-mythos-5-1`, `claude-opus-5-6`, `claude-sonnet-5-6`, `claude-opus-5-5` and `claude-sonnet-5-5`. With any of them, the way to get a consultation is to nudge the call from the prompt.

She removes the forced setting, keeps the `advisor_20260301` definition in `tools`, and adds an instruction:

```text
Before writing any migration SQL, call the advisor tool to plan the steps.
```

An `advisor_tool_result` block in the response shows that the advisor was called.